Connected services can stay unloaded in a Claude conversation until a request calls for them. Claude then runs a search, identifies the most relevant connectors, and brings in only that subset. Users should expect a possible extra step before a connector gets used, since the search comes first. This behavior belongs to the On demand option of the Tool access setting, which every user has on Claude, Cowork, Claude Desktop, and Claude Mobile.